The work email address you use in Claude Desktop has to be the same one you used on the Claude for Government web app before your old conversations and projects can be copied over. Having had a web app account in the first place is also required. These matching accounts are a prerequisite of the Claude for Government Web import, which you run from Claude Desktop's **Settings**.